**Running helpers in the background while awaiting the lead**

For three Claude agents to work concurrently yet yield one answer, the Claude Cookbook's fixed N-agent team pattern treats the lead differently from the helpers. Every name goes through `hub.register(n)` on the shared message hub before any agent begins. The two helpers are wrapped in `asyncio.create_task(run_agent(...))`, where `run_agent` is the recipe's tool-use loop on the Anthropic Python SDK. Only the lead is awaited inline, and its return value becomes the result:

```python
return await run_agent(
    hub,
    "lead",
    system=TEAM_SYSTEM.format(name="lead", peers=names[1:]),
    first_user_turn=TASKS["lead"],
)
```

`TEAM_SYSTEM` is a template naming the agent and its peers, `names` lists the agents, and `TASKS` holds their persona tasks. The function doing all of this is `run_team`.